**Two things eat my week: answering "what does the policy say?" and chasing who's stuck on what. Can Claude Tag take either one?**

It can handle both once an admin connects the right tool to the channel. For policy questions, connect your document store. Claude Tag then reads the current version of the document and answers from it, quoting the relevant section and linking to it so the asker can check the wording.

For blockers, the tool to connect is your ticket or project tracker. Claude reads the tracker and the channel discussion together, then tells you who is blocked, what they're blocked on, and how long it has been going on.